**The same developer shows up three times for one date in our Claude Code analytics export. Should I dedupe?**

Sum those rows; dropping them would undercount. The Claude Code Analytics API, part of the Admin API on the Claude API, reports by actor, which means a user or an API key. One actor gets a separate record for every combination of four values seen that day: `terminal_type`, `customer_type`, `subscription_type` and `is_remote`.

For example, a developer who used Claude Code in `vscode` and also in `tmux` has different `terminal_type` values and therefore separate records. Remote sessions (`is_remote` is `true`) and local ones (`false`) are split the same way. An actor's daily totals come from adding all of its records for that date.